**Do button clicks and form submissions in a Zoom chatbot come through the same webhook event? I was going to handle them in one case.**

They arrive separately, so plan for two cases. The Team Chat skill in the partner-built Zoom plugin (in Anthropic's knowledge-work-plugins repository) says the Zoom Chatbot API sends `interactive_message_actions` when a button is clicked, and you use it to handle button actions. When a form is submitted, the event is `chat_message.submit`, which you use to process the form data. The skill's button handler looks like this, with `sendChatbotMessage` as the helper that posts the bot's reply:

```javascript
case 'interactive_message_actions': {
  const { actionItem, toJid, accountId } = payload;

  if (actionItem.value === 'approve') {
    await sendChatbotMessage(toJid, accountId, {
      body: [{ type: 'message', text: '✅ Approved!' }]
    });
  }
}
```